**Can I treat `granted_at` on a plugin share as the date someone first got access? I've been assuming it never changes.**

That assumption is unsafe. In the response from List Plugin Shares in the Claude Plugins API (Claude Enterprise only), `granted_at` is a date-time string recording when the share was given, for example `2026-03-14T09:26:53.589793Z`. If the share's role is later changed in claude.ai, the share is re-granted, and `granted_at` then holds the time of that change rather than the original grant time.

A share given in March whose role was edited in June therefore reports the June time. Keep this in mind when reading the list order too, since the endpoint returns the most recently granted shares first.